An online retailer's repricing agent began making poor suggestions in one session, so an engineer paused that single session and left it for later review. The deployment runs self-hosted Claude Managed Agents 0.14.0, and an upgrade to 0.20.0 is scheduled before the review.

The pause can't be relied on across that upgrade. Sessions paused individually in 0.14.0 can run again on the newer release. To keep such a session stopped, pause its agent before you upgrade.

An agent pause has a wider reach: it stops all of the agent's sessions, including the healthy ones. The retailer has to weigh keeping the one session stopped against halting every repricing session. If the session must stay stopped, the engineer pauses the repricing agent while 0.14.0 is still running and then proceeds with the upgrade.